**Asking Claude one question about several pictures**

A question whose answer draws on more than one picture can go to Claude in a single request. Add one `image` block per picture to the same `user` message in the Messages API, then close the `content` list with a `text` block that asks the question, and Claude reasons over all of them together. The Claude Cookbook's vision notebook from May 8, 2024 presents this as multiple images as input, with `claude-opus-5-5` as the model. A Python SDK version:

```python
import base64
from anthropic import Anthropic

client = Anthropic()
MODEL_NAME = "claude-opus-5-5"

content = []
for path in ["receipt1.png", "receipt2.png"]:
    with open(path, "rb") as f:
        data = base64.b64encode(f.read()).decode("utf-8")
    content.append({"type": "image", "source": {"type": "base64", "media_type": "image/png", "data": data}})
content.append({"type": "text", "text": "Output the name of the restaurant and the total."})

message_list = [{"role": "user", "content": content}]
response = client.messages.create(model=MODEL_NAME, max_tokens=2048, messages=message_list)
```